Plugins, Desktop and Engineering are the categories that Anthropic's Claude changelog assigns to one Claude Code update, filling the Feature, Surface and Department fields in that order. The update filed this way is "Theme Claude Code on desktop", which lets users restyle the Code tab of the Claude desktop app with mods.